**I capped max_tokens at 4096 on the Claude API and asked for several stories in XML tags. Claude will wrap up and close the last tag before it runs out, right?**

Don't rely on that. `max_tokens` can stop output mid-sentence, leaving a tag open. An Anthropic Claude Cookbook notebook published May 8, 2024 shows this with the legacy model `claude-haiku-4-5` and the Python SDK. With `max_tokens=4096`, it asked for five stories of at least 1000 words each, in `<story_1>`, `<story_2>`, ... tags. Four stories came back complete. The fifth broke off partway, with no `</story_5>`.

The response's `stop_reason` field reveals the cutoff:

```python
# message = client.messages.create(...)
print(message.stop_reason)
# max_tokens
```

Check it before parsing the tags. Current models accept much larger `max_tokens` values, up to 128K output tokens, so one request usually suffices.